Rules disputes at a board game café are settled by a referee bot. The prototype ran on the Claude Messages API and sent rulebook passages, each labelled with its origin, in the same turn as the player's question. Rebuilding it on Managed Agents, the developer plans to attach those passages to each `user.message` event.

That placement doesn't carry over. The passages are `search_result` blocks, which wrap text with a source and title. The Messages API allows them directly in a user message, but Managed Agents accepts them only in tool results and not in `user.message` events. The bot needs a custom rulebook lookup tool whose answer, sent as a `user.custom_tool_result` event, contains blocks like this:

```json
{
  "type": "search_result",
  "source": "https://example.com/rules/trading",
  "title": "Trading Phase",
  "content": [{ "type": "text", "text": "Players may trade only on their own turn." }],
  "citations": { "enabled": true }
}
```

Managed Agents requires `citations` on every block, with `enabled` set to `true`, yet its `agent.message` events don't include citations.